**New to this: I connected Claude Desktop to our Windows build machine over SSH, typed `/resume`, and got "Sessions on this host can't be listed." What did I do wrong?**

Probably nothing. In a Claude Desktop SSH remote session, `Sessions on this host can't be listed.` means that either your device or the host doesn't qualify for resuming saved sessions. A host that runs Windows is one example of a host that doesn't qualify, and that matches your build machine. Windows isn't the only possible reason for the message, so when it appears for some other cause, the next step is to check the log.